**"Decline" on a Claude in Chrome permission prompt**

"Decline" is one of three options on the "New permissions required" prompt, which Claude in Chrome shows on websites where every action needs your approval. Choosing it prevents Claude from taking the requested action. Afterward, you can try a different approach or skip the task. Claude in Chrome is available on Pro, Max, Ultra, Team, and Enterprise plans.